The invoice-extraction service at a logistics startup still uses the Claude model and settings that its first developer picked for a demo. The current owner wants a smaller bill and assumes that staying on an older model keeps costs down.

A cost review of a Claude API application records which model and which `effort` level the code uses. It then asks whether either was ever swept against an eval, meaning that the options were compared on the project's own quality test. Here neither was.

The review also notes whether the model is a generation or two behind the current one in its tier, because moving up is a cost lever. Spend is measured per completed task, and a cheaper model that fails still bills its tokens and then the retry. Model and effort changes are tradeoffs, so they come after free wins such as prompt caching.